Security information and event management (SIEM) correlation is one of three design choices in a production integration with Anthropic's Compliance API. It concerns how the integration's output lines up with the SIEM system. The other two choices are how the Activity Feed is consumed and where long-term copies of activity and content are stored. All three are independent of the endpoints themselves.